Paytm Payment Gateway, the Claude marketplace listing that connects a Paytm merchant account to Claude, has three tools for orders and two for payment links. The order tools are:

```
fetch_all_orders
fetch_order_status
fetch_order_by_transaction_id
```

The payment link tools are:

```
fetch_payment_links
fetch_transactions_by_link_id
```

Together these five account for part of the listing's 12 tools.